Kilo by Anaconda, an AI coding agent, is run by teams with Claude models, according to its listing on the Claude marketplace. The listing names three kinds of work that teams hand to it: multi-step changes, refactors and pull request reviews. It also states that everything stays grounded in the team's own codebase, its environments and the models it has approved.